Before wiring alerts to a customer-owned storage bucket on the Claude API, ask what the bucket holds. If a workspace uses it for Sealed Safety Data, or its status is `draining`, Anthropic's daily check includes it. If it gets only Transcripts and Safety Cases, don't count on webhooks to watch it. For a covered bucket, organization webhooks (beta) report a failed check as `external_storage.failed`. A later passing check, following that failure event, is reported as `external_storage.recovered`. Both names reflect the Admin API, which calls these buckets External Storage.